The Whimsical plugin for Claude, a diagram and document plugin in the Claude marketplace, lists 24 tools. In the listing's order they are `search`, `fetch`, `get_resources`, `how_to`, `create_resource`, `add_board_content`, `edit_board`, `edit_doc`, `edit_mindmap`, `edit_sequence_diagram`, `edit_flowchart`, `edit_wireframe`, `layout_flowchart`, `arrange_objects`, `copy_resource`, `move_resource`, `update_resource`, `delete_resource`, `get_comments`, `edit_comment`, `get_history`, `get_user_view`, `send_feedback` and `upload_attachments`.